"This agent triages. A lawyer reviews, flags, decides." With those two sentences Anthropic limits the role of an agent that scans a launch tracker and writes a memo on which launches need legal attention. An item that the memo marks "needs review" is a lead for the product counsel to follow up and carries no verdict, so the counsel's job remains with a person. The quotation comes from the README of the Launch Radar managed-agent template in the claude-for-legal GitHub repository, which rules out treating the agent as a replacement for the product counsel.